**Can Enrichley burn through my credits in Claude before I know the price?**

For paid searches and enrichment runs, no. You review the quantity and the maximum credits, then confirm before the run starts. Quotes are free, and previews are free as long as they fall within your free allowance. The whole exchange happens in plain language inside Claude. One exception applies: standalone single-email validation costs 1 credit per check and has no separate quote or confirmation. When a run is finished, you download the completed prospect list from Enrichley.